An auction house's cataloguing backend is written in C#, and its developer has just created a place for the agent's long-term notes on Claude Managed Agents. She saved the label "Consignor Notes" in her config and now needs to know which value links those notes to a new session.

The value is the memory store's ID, not its name. A memory store (beta) is a persistent collection of text documents, and each one has an identifier that begins with `memstore_`, for example `memstore_01Hx...`. That identifier is what gets passed when attaching the store to a session.

Field spelling depends on the SDK. Python uses lowercase:

```python
print(store.id)  # memstore_01Hx...
```

The C# and Go SDKs capitalize the same fields as `ID`, `Name` and `Description`. Her config should hold the `ID` value returned when the store was created.